Teams that reach Claude models through Microsoft Foundry have one platform-specific condition to meet before using Claude Opus 5.6. The model is available there under the ID `claude-opus-5-6`, but the choice of hosting option is not open for it. The option that Claude Opus 5.6 needs on Foundry is the one named **Hosted on Anthropic**.